**Worked example: a suggestion for a transactional lawyer**

Suppose a transactional lawyer has just finished a task in one of the legal plugins and invokes `/related-skills-surfacer`, the skill in the legal-builder-hub plugin (Anthropic's claude-for-legal repository) that suggests community skills. Its instructions take Claude through the following.

*Context comes first.* Claude is told to load the practice profile and the list of installed skills from `~/.claude/plugins/config/claude-for-legal/legal-builder-hub/CLAUDE.md`, together with the registry cache from the registry-browser skill.

*Three tests are applied.* The description of what the lawyer was just doing is compared with the registry's skills. Imagine three candidates whose descriptions share keywords with the task, so all pass the keyword-overlap test. One is a litigation skill, which fails the practice profile test; the skill's own example is "don't suggest litigation skills to a transactional lawyer". A second is already installed, so it is excluded. The third fits the profile, is not installed, and matches strongly.

*A short message is produced.* It follows this template, giving the name, registry and description of the community skill and the command for trying it:

> 💡 The community has a skill for this: **[name]** from [registry] — "[description]". `/legal-builder-hub:skill-installer [name]` to try it.

*The decision returns to the lawyer.* Claude is told to close with the next-steps decision tree from the `## Outputs` section of CLAUDE.md, with options customized to what the skill just produced. Its five default branches (draft the X, escalate, get more facts, watch and wait, something else) are a starting point rather than a lock-in, and the lawyer picks.